**Five endpoint groups, two scope levels**

Account, API Connector, Cisco/Polycom Rooms, Participant and Room Template are the five groups under which the Zoom plugin's granular OAuth scopes reference organizes one Zoom product's endpoints. Each endpoint in those groups is listed with both an `:admin` scope and a `:master` scope, for example `crc:write:apiconnector:admin` alongside `crc:write:apiconnector:master`. The product is the Conference Room Connector, abbreviated CRC, and all of its scopes begin with `crc`.